Every merge in a telehealth scheduling app triggers a test suite that makes hundreds of real Claude API calls. The tests eat into the prioritized capacity that the company reserved for live users, so developers have been postponing them until night.

The Messages API `service_tier` parameter controls which tiers a request can use. `"auto"`, the default, uses Priority Tier capacity if available and falls back to other capacity if not. `"standard_only"` uses only standard tier capacity, which suits the tests. In Python:

```python
client = anthropic.Anthropic()

message = client.messages.create(
    model="claude-sonnet-4-6",
    max_tokens=1024,
    messages=[{"role": "user", "content": "Suggest an appointment time."}],
    service_tier="standard_only",
)
```

Production calls keep `"auto"`. Priority Tier needs an existing capacity commitment; service tiers are legacy and commitments are no longer available for purchase.